**Two housemates type at once**

Everyone in a household shares one chat with a grocery-list assistant. When two people send a message within a second of each other, one of them gets a 400 error.

Both requests name the same previous response. In message threads on the Claude API (beta, header `message-threads-2026-08-12`), a turn sends only new messages plus this parameter:

```json
"thread": {"type": "continue", "previous_message_id": "<previous id>"}
```

Each response `id` can be continued once, and timing decides the error code:

- `thread_continue_in_flight`: another continue request from that `id` is still running. Usually that is the client's own earlier attempt. Let it finish and continue from its response `id`, or replay.
- `thread_already_continued`: the `id` has been used. Continue from the thread's latest response `id`, or replay if the client never received that response.

To replay, send the full conversation in a new create request. Sending the household's messages one after another avoids the collision.